The model-update skill in Anthropic's anthropics/financial-services repository recalculates valuation in its fourth step, Valuation Impact, using the estimates that were just updated. A table reports Prior, Updated and Change for four rows. The rows are DCF (discounted cash flow) fair value, P/E (NTM EPS × target multiple), EV/EBITDA (NTM EBITDA × target multiple) and the price target. NTM stands for next twelve months, and EPS is earnings per share.